An editing script might send the same lengthy style guide to `claude-opus-5-6` on every cURL call while changing only the user message. Prompt caching in the Claude API covers this case. The guide is placed in a text block, `system` is sent as an array containing that block, and the block is given `cache_control` with the type `ephemeral`. The request body then reads:

```json
{
  "model": "claude-opus-5-6",
  "max_tokens": 16000,
  "system": [
    {"type": "text", "text": "<long style guide...>", "cache_control": {"type": "ephemeral"}}
  ],
  "messages": [{"role": "user", "content": "List the rules about headings"}]
}
```